**Which EFS calls need the beta value passed manually in C#?**

Q: I'm auditing our C# code. Some storage calls pass `efs-2026-10-01` and others don't. I'd assumed the SDK either always adds it or never does. Is half of this code wrong?

A: The mix may be correct, because the behavior depends on the request type. For Enterprise Frontier Safeguards (EFS, in beta), the Anthropic SDKs, C# included, add `anthropic-beta: efs-2026-10-01` automatically to External Storage requests. An External Storage is the Admin API's record of your bucket, not the bucket itself.

Workspace requests that set `inference_data_privacy` get no such header from the SDK. Attaching customer-owned storage to a workspace and detaching it fall in that group, so check that each of those calls passes `efs-2026-10-01` to the SDK explicitly.